The create response for a Claude Managed Agents (beta) session omits the `initial_events` that were sent with the request, even though they are already stored. Before it returns, each event has been validated, persisted in list order and assigned an ID by the server. To see them, list the events of the created `session` with the Python SDK `client`:

```python
for event in client.beta.sessions.events.list(session.id):
    print(event.type)
```

On Amazon Bedrock, most standard session samples need changes.